An operations developer at a game studio pins every tool and upgrades quarterly, including the program that checks Anthropic's access records. That schedule is too slow for this tool.

`axt-verify` is Anthropic's open-source verifier for the Access Transparency transparency log (beta, read through the Compliance API). Events enter the log as leaves, and a leaf version is a fixed set of fields. Each release rebuilds only the leaf versions defined when it was released.

| Leaf version | Releases that rebuild it |
| --- | --- |
| `0x01` | Every release |
| `0x02` | `v0.2.0` and later |

The studio should assume its log can start writing a new version at any time once a release that rebuilds it is published, and install that release as soon as it is published. `axt-verify version` prints the release in use. A new installation gets the newest release.